**Q: Is there a simple gut check for whether our security around AI agents is good enough? I'd like something I can ask in a team meeting.**

Anthropic's Zero Trust for AI Agents guide offers two questions that security teams should be able to answer. The first is: "would we know within an hour if an agent went rogue?" The second is: "Can the team take time off without worrying about undetected agent misbehavior?" If the answers are uncertain, the guide concludes that the foundational controls need more work. Both questions appear in Phase 8 of the guide's agent implementation workflow, "Measure what matters".